**Your tally is under the cap, yet the Claude Tag update fails**

Counting entries from a repository read can understate how close a Bundle is to its limits, because hidden access counts too, for example repositories the GitHub App stopped reaching. When an update adds an entry, the Bundle may span at most 32 GitHub organizations and personal accounts. Within any one of them, it may hold 5,000 read-only repositories and 5,000 individually named repositories with write access. Crossing any of these lines makes the Claude Tag API (beta, Claude Enterprise only) reply `400` with `repository_limit_exceeded`.